"Can we show a countdown beside the link?" asks the front-end developer of a dark-web monitoring console. The link sends customers to Anthropic's Verification Portal to connect their organization, and the developer planned to decode the token in the URL to find a deadline.

No decoding is needed. When the backend calls `POST /v1/user_profiles/{id}/action_urls` on the Claude API to create an enrollment link for a customer's user profile, the response states the deadline:

```json
{
  "type": "user_profile_action_url",
  "url": "https://portal.anthropic.com/enroll?enrollment_token=...",
  "expires_at": "2026-03-15T11:00:00Z"
}
```

`expires_at` is the time the link stops working, about an hour after creation, and it can drive the countdown.

The `url` value is handed to the customer unchanged. Parsing it or assembling one by hand is unsafe because the format can change.